Two hundred neglected deployment scripts sit in a marketing agency's repositories, and one engineer must tell finance what an autonomous cleanup might cost per job. She also wants to know whether long jobs can stop before finishing.

A measured reference exists for Claude Managed Agents. In Anthropic's runs of Terminal-Bench 3, a public benchmark of 74 terminal tasks, on August 27 to 28, 2026, Claude Opus 4.7, Claude Opus 4.8, and Claude Opus 5 each spent $8 USD to $15 USD per task at `high` effort. Costs were list prices, re-priced request by request from usage records with the 5-minute prompt cache lifetime.

At that range, 200 comparable tasks would come to $1,600 to $3,000 USD, though her scripts are not benchmark tasks. As for early stops, Claude Opus 4.7 ended 11 of its 148 attempts at its output cap.